Sixty seconds of silence means "probably stuck": that is the rule a developer at an independent record label coded to spot when the release-planning agent needs a human. The timer cannot say which action is holding things up.

Claude Managed Agents (beta) reports this state directly. If a tool call is still waiting when the session has nothing else to do, the session emits a `session.status_idle` event whose `stop_reason.type` is `requires_action`. The `stop_reason.event_ids` array names the calls that still wait on you.

The list can mix two needs. Calls whose `evaluated_permission` is `"ask"` want a `user.tool_confirmation` event that allows or denies them. Custom tool calls, which the label's application runs itself, can be listed because they need a custom tool result. Match each ID to its tool-use event to tell them apart. In a session with async tools, the idle event might never come, so answer from the tool-use event there.